An airline caterer's menu planner uploads a folder to Claude Cowork that teaches Claude to build galley load sheets, and finds she can't use it right away. A colleague's folder from yesterday works but displays a caution notice. Both ask the help desk what is going on.

Their Claude Enterprise organization has **Plugin security scanning** turned on, which scans custom Agent Skills uploaded or edited in claude.ai and Cowork. The state of the scan decides whether each Skill is usable:

| Scan state | Result |
| --- | --- |
| Not yet completed | Blocked from use |
| Failed | Blocked from use |
| Passed with a warning | Usable, behind a caution notice |

The planner's Skill is either still being scanned or has failed. Her colleague's passed with a warning. Some failed Skills can be allowed by an organization owner, or by a member whose custom role can manage **Libraries**.